**Q: To be safe I was going to pass both `resource` and `base_url` to the Python `AnthropicFoundry` client for Claude in Microsoft Foundry. Any harm?**

Pass only one, because the two parameters are mutually exclusive. They are alternative ways of telling the client where your Foundry endpoint is. Given `resource`, your Foundry resource name, the SDK constructs `https://{resource}.services.ai.azure.com/anthropic/` for you. Given `base_url`, you supply the full URL yourself.

```python
import os
from anthropic import AnthropicFoundry

key = os.environ.get("ANTHROPIC_FOUNDRY_API_KEY")

# Option 1: resource name
client = AnthropicFoundry(api_key=key, resource="example-resource")

# Option 2: full base URL
client = AnthropicFoundry(
    api_key=key,
    base_url="https://example-resource.services.ai.azure.com/anthropic/",
)
```

Both options point to the same URL here. Keep whichever suits your configuration and delete the other.